A freelance mobile developer has agreed to add live video sessions to a client's iPhone app, and before writing any code she wants a checklist of the settings the project needs. The iOS environment variables reference in the video-sdk skill of the Zoom plugin, a partner-built plugin in Anthropic's knowledge-work-plugins repository, supplies that list for a Zoom Video SDK integration.

Three variables are required:

- `ZOOM_VIDEO_SDK_KEY`
- `ZOOM_VIDEO_SDK_SECRET` (server only)
- `VIDEO_SDK_TOKEN_ENDPOINT`

Two more are marked as runtime variables:

- `VIDEO_SDK_SESSION_NAME`
- `VIDEO_SDK_USER_NAME`

The two groups differ in where their values come from. She looks up the key and secret in Zoom Marketplace and takes the endpoint from her backend config. The session name is generated by the application workflow, and the user name is derived from the app's identity or profile.